The `run` method of `client.beta.deployments` in the Python SDK fires a Claude Managed Agents (beta) scheduled deployment on demand. A scheduled deployment normally creates a session each time its cron expression matches. Calling `run` creates one immediately, so the deployment can be tested before anyone depends on the schedule. The SDK adds the `managed-agents-2026-04-01` beta header automatically, and the raw HTTP form is `POST /v1/deployments/{deployment_id}/run`.

```python
# deployment was returned by client.beta.deployments.create(...)
client.beta.deployments.run(deployment.id)
```